Compaction swaps older content in a Claude conversation for a concise summary, and one reason for doing so is quality. Responses degrade as a conversation grows, and a small active context works against that decline. On Claude Platform, threshold compaction (beta) performs the swap automatically when input tokens reach a threshold that the developer sets on the request.